`CwdChanged` is a Claude Code hook event that runs when a shell command in the main conversation changes the working directory. A typical trigger is Claude executing a `cd` command. The event has no matcher support, so a registered `CwdChanged` hook fires on every occurrence and can't be narrowed to particular cases through a `matcher` value.